**`allowed_domains` on a listed agent: stay inside the session agent's list**

`allowed_domains` on an agent listed in `predefined_agents` of `subagents` should sit within the `allowed_domains` of the session's agent. That is the way to avoid an empty overlap in a Claude Managed Agents (beta) multiagent session. With no domain in common, every `web_search` or `web_fetch` call from the listed agent fails with `url_not_allowed`. For example, under a session agent that allows `example.com` and `example.org`, a listed agent can safely allow `example.org` or `docs.example.com`.